`allow_mcp_servers` and `allow_package_managers` are Boolean attributes of the `limited` network policy in the `anthropic_beta_environments` data source of the Anthropic Terraform provider. `allow_mcp_servers` permits outbound access to MCP server endpoints configured on the agent. `allow_package_managers` permits outbound access to public package registries such as PyPI and npm. Each grants access beyond `allowed_hosts`, the list of domains the container can reach.